A newly described IP asset reaches the register in `portfolio.yaml` through three steps. Its next deadlines are computed; missing jurisdiction rules are gathered from the user through the `custom_rules` capture flow, a step that applies only when the jurisdiction isn't built in; and the entry is added at the end of the `assets:` list. Claude is instructed to carry out these steps after the interview in `/ip-legal:portfolio --add`, a mode of the portfolio skill in the ip-legal plugin of Anthropic's claude-for-legal repository.